`--disallow-tools` is a flag that Claude Code 2.1.299 (October 14, 2026) added to the `claude plugin eval` command. It keeps specific built-in tools, such as Agent, out of eval runs. The release also added a matching field for eval cases, `disallowed_tools`, which serves the same purpose of excluding named built-in tools.